How much an investor owes in fees, or whether a position is over a risk limit, has only one correct answer under fixed rules. To make identical data always produce an identical result, with logic open to testing and audit, leading investment firms run such calculations as deterministic code. Claude can author that program along with tests to verify it, according to Anthropic's guide "The AI investment firm," which counts this among its six best practices.